**New to this. I copied the `key-policy.json` template for using an AWS key with Claude. Which bits do I edit, and where do the values come from?**

The key policy template for a Claude customer-managed encryption key (CMEK) in AWS KMS has two placeholders:

```json
"AWS": "arn:aws:iam::<AWS_ACCOUNT_ID>:root"
```

```json
"kms:EncryptionContext:anthropic:org_uuid": ["<ORGANIZATION_UUID>"]
```

`<AWS_ACCOUNT_ID>` is your own AWS account ID. `<ORGANIZATION_UUID>` is your Anthropic organization ID, entered as the UUID without its `org_` prefix.

You can copy the organization ID from either of two places. In the Claude Console, it is on the Organization page at platform.claude.com/settings/organization. In claude.ai, open **Organization settings** and go to the **Organization and access** page. The number `915198916910` elsewhere in the template is part of Anthropic's published role ARN and isn't a placeholder.